Committing work, pushing it and opening a pull request with one slash command is the job of `/commit-push-pr`, described in its own frontmatter as "Commit, push, and open a PR". Anthropic publishes it as part of the Commit Commands plugin (`commit-commands`), a plugin for automating common git operations. To read the command's definition, open the GitHub repository anthropics/claude-plugins-official and go to this path:

```
plugins/commit-commands/commands/commit-push-pr.md
```